`PluginInstallationSetting` is the object in each item of the `data` array returned by List Plugin Installation Settings, a Plugins API endpoint for Claude Enterprise organizations. Its fields are `type` (always `plugin_installation_setting`), `plugin_id`, `installation_preference`, `target`, `created_at` and `updated_at`. `created_at` is when the target was first given a setting for this Plugin, and `updated_at` is when its setting last changed.

```json
{
  "created_at": "2026-03-14T09:26:53.589793Z",
  "installation_preference": "auto_install",
  "plugin_id": "plugin_01JyHfbRkZvD1gW7oTqXc3Ne",
  "target": {
    "type": "organization"
  },
  "type": "plugin_installation_setting",
  "updated_at": "2026-03-14T09:26:53.589793Z"
}
```